A Team or seat-based Enterprise member with usage credits who suddenly cannot use Claude, Claude Cowork or Claude Code may have gone past the amount set for their spending. Access returns at the next billing period, or sooner if the limits are adjusted. When the cap was defined for that member personally, credits stay paused automatically through month's end, and work resumes after usage limits reset. The setting behind this behavior is the monthly spend limit.